`org_hipaa_self_serve_enabled` is an activity type in the Compliance API feed, `GET /v1/compliance/activities`. It records two things done by a primary owner of the organization through the self-serve flow: accepting the Business Associate Agreement and enabling the HIPAA configuration for the organization. Like other activities in the feed, it includes an `actor` along with the optional fields `id`, `created_at`, `organization_id` and `organization_uuid`.